A new contracts manager is about to receive her first automated review of a vendor agreement and asks how the document will be laid out.

The vendor-agreement-review skill in the commercial-legal plugin of Anthropic's claude-for-legal repository gives Claude a memo template. It opens with the work-product header, the review date, the contract value and term, and the line "Our role: Customer". The sections follow in this order:

```markdown
## Bottom line
## Deal-breaker check
## Issues by severity
## Favorable terms
## Missing provisions
## Approval routing
## Redline package
```

The deal-breaker check reads either ✅ Clear or ⛔ Present. Issues are grouped Critical → Low. The redline package is filled in only if requested, with consolidated markup-ready language for all proposed changes. The skill's aim is a memo the lawyer can act on in one pass.